Hosted on Azure and Hosted on Anthropic are Microsoft Foundry's two hosting options for Claude, and some features exist on just one. Fast mode for Claude Opus 5.5 is hosted on Azure only and comes as a separate deployment named `claude-opus-5-5-fast`. Per-message `effort`, the beta in which a system message's `output_config` sets effort, goes the other way for Claude Opus 5.6 and the supported Fable and Mythos models: it works only on Hosted on Anthropic deployments. Foundry's other models that support per-message `effort` have no such hosting restriction.